**Q: I merged two agents, ran my eval once, and latency dropped with everything passing. One clean run should be enough to ship, yes?**

Anthropic's experience says otherwise. When it tested folding one subagent into another on a sample support agent, as reported in October 2026, latency fell but a process that had been passing broke. The main agent was holding the order lookup tool and answered on its own, without asking the shipping specialist for the delivery date. That break showed up in only one run out of two, so Anthropic advises running each task more than once. Before each change, it also advises making sure the eval has a task for every chain of agents that runs together in production and for every rule the agent must not break.